Claude Approvals is a beta agent in Anthropic's Claude Ship that applies an approval policy to pull requests. The team writes that policy as a file in the repository, and Anthropic compares it to "a smarter CODEOWNERS file." When the policy allows it, Claude can approve routine changes on its own; for certain scenarios, the policy can require deeper human sign-off. Claude Approvals can weigh various signals, including findings from Code Review or classifiers the team defines in natural language.